**Two MCP milestones: Claude Code 2.0.22 and 2.0.30**

Running SSE MCP servers on the native build of Claude Code, Anthropic's agentic coding tool, was enabled in version 2.0.30. Enterprise control over MCP had arrived several releases earlier. For organizations that manage Claude Code centrally, version 2.0.22 shipped the change that the changelog records as "Add support for enterprise managed MCP allowlist and denylist".